The ticketing system at Tomasz's company offers an MCP server that requires pre-configured OAuth credentials, and its sign-in redirect has to come back to port 8080. Tomasz keeps a sticky note reminding him to pass the port option each time he adds the server to Claude Code.

An environment variable replaces the note. `MCP_OAUTH_CALLBACK_PORT` gives Claude Code a fixed port for the OAuth redirect callback. It is an alternative to the `--callback-port` flag when adding an MCP server with pre-configured credentials.

```bash
export MCP_OAUTH_CALLBACK_PORT="8080"
```

Tomasz sets it in the shell before adding the server and can then leave `--callback-port` off the command. A variable set this way lasts for that terminal session. Putting the `export` line in `~/.bashrc`, `~/.zshrc`, or his shell's profile file sets it for every session.